A workload authorization grant identifies two things: an agent in Claude Managed Agents and the organization it belongs to. It is a short-lived JWT whose format builds on the Workload Authorization Grant draft specification, and the feature is in beta, by request. Before issuing a token, the authorization server must confirm that the `typ` header is `oauth-wag+jwt`, as in this decoded header:

```json
{
  "alg": "ES256",
  "typ": "oauth-wag+jwt",
  "kid": "key-..."
}
```